# Decision guide: update, leave alone or archive a Managed Agents resource

Teams running Claude Managed Agents accumulate agents (stored configurations), environments, vaults of credentials, memory stores and finished sessions. The three ways of handling them differ in what can be reversed.

| Goal | Action | Consequence |
|---|---|---|
| Change an agent's behavior | `POST /v1/agents/{id}` | A new version is created if the agent changed |
| Keep old behavior for some runs | Pin with `{type: "agent", id, version}` | Those sessions stay reproducible |
| Tidy up after a run | Leave the resource alone | Nothing is locked |
| Retire a resource at the user's explicit request | `.archive()` | Permanent |

**Choose an update** whenever the aim is different behavior. Creating a replacement agent and archiving the original is the wrong route, because versioning already covers the change: running sessions keep their pinned version while new ones get the latest. An agent managed with `ant apply` is updated by editing its file and re-running the command.

**Choose archiving only when the user asks for it.** Managed Agents has no unarchive for any resource. Agents, environments, sessions, vaults and credentials turn read-only, and a memory store stops accepting writes. For that reason `.archive()` does not belong in cleanup code for a session or for a production agent, environment, vault or memory store.

**Consider both kinds of session before archiving.** A new session cannot reference an archived agent, environment or memory store. Sessions that already exist continue, but a session that keeps working after its memory store was archived is writing data that never reaches the store.